A spreadsheet kept by the developer of a ski-resort lift-pass system ranks Claude Fable 5.2, Claude Fable 5.1 and Claude Opus 5.5 by Anthropic's scores on the SWE-bench Pro coding benchmark. He reads the rows as one race under identical conditions, and they need a caveat.

The comparison matches the problems but not the grading. Fable 5.2 was graded in containers with no network access, where the reference solution fails on 15 of 478 problems, so these comparisons use the remaining 463. Fable 5.1 and Opus 5.5 were graded with network access. The Opus 5.5 rows are the same runs as in Anthropic's other comparisons, recounted over the 463 problems: two each at `medium` and `high` effort, and one at `xhigh`.

He should note the grading difference in the spreadsheet and settle close calls by running the three models on his own tasks in one environment.